**What does `--web` do on `ant beta:sessions connect`? Can I bookmark the link and come back whenever I like?**

`ant beta:sessions connect` is the Anthropic CLI's interactive session viewer, and passing `--web` to it gives you a local viewer for the session. Be careful with the bookmark plan: the `--web` viewer is local, and it is subject to rules about its URL and its lifetime. Check those rules before you depend on the link staying usable.

The command itself offers keybindings for interactive use and a prompt to allow or deny tool calls.